**Questions and answers: single-level admin permissions and Libraries on Claude Enterprise**

*Does every admin area in a Claude Enterprise custom role offer both read-only and full access?*
No. Of the eight areas, Identity & Access, Billing, Privacy, and Libraries offer both View and Manage. Analytics has View only. User Management, Directory management, and Claude Design Admin have Manage only. All of them apply only to members whose role is "Custom."

*Can a custom role get a read-only Members page?*
The Members page in organization settings has no view-only mode. It requires User Management, which lets the member invite people, change member roles, remove members, and manage pending invitations.

*Does a member with Libraries at Manage also need Directory management?*
Libraries at Manage includes directory management, along with adding, editing, and removing organization-shared skills, plugins, and connectors.

*What does Libraries at View show?*
It shows the organization's plugins and skills, marketplaces, publish requests, and connectors, without the ability to change them.

*What does Directory management grant on its own?*
A member with it can submit and manage directory listings and can view observability for listings the organization has published.

*Who can change the default design system without being an Owner?*
A member whose custom role grants Claude Design Admin can set the organization's default design system. The same permission covers publishing and deleting design systems.